Marta leads a small team at a logistics company. Over several months she has collected custom instructions and shortcuts for Claude Code, and she wants to bundle them into one package that her colleagues can install. She has never built such a package and is unsure what goes into it.

The claude.com plugin marketplace lists a plugin made for this job: the Plugin Developer Toolkit, identified as plugin-dev. It is a development toolkit for building Claude Code plugins. It comes with skills for creating agents, commands, hooks and MCP integrations, and it gives guidance on plugin structure, which is the part Marta is least sure about.

She can start by running `/plugin-dev:create-plugin` for a guided workflow. She can also ask "what's the best plugin structure?", and the toolkit loads the relevant skill automatically.